**Q: I put @ in front of file paths in Claude Code because I assumed it's the token-saving way to reference a file. Correct?**

It's the other way around. In Claude Code, the @ prefix injects the entire file into context, along with its `CLAUDE.md` tree (`CLAUDE.md` files hold project notes for Claude). When your goal is to save tokens, type the bare path with no @ in front of it. Mentioning a plain path lets Claude open the file and read selectively, rather than loading all of it up front.

So `@src/auth.ts` brings in the whole file plus its `CLAUDE.md` tree, while "look at the `validateToken` function in `src/auth.ts`" leaves Claude free to focus on that one function.